**What background about my organization can I give Claude Code's auto mode classifier, and what happens if I give none?**

That background goes into the context slots of `autoMode.environment`, the setting that describes your infrastructure to the classifier that reviews tool calls in auto mode. The slots are Organization, Primary use of Claude Code, Cloud provider(s), Repository visibility, Internal sharing / snippet hosting, Org-specific CLIs, Secrets management, CI/CD deploy targets, Network posture, Host containment (v2.1.257 or later), Protected deployment namespaces / environments, and Data retention / declassification.

A slot you leave alone holds either `None configured` or a conservative assumption. Primary use, for instance, starts as software development. Protected deployment namespaces / environments borrows the default of the Sensitive remote targets slot until you name yours.